**Tracking spend across eval rounds**

Failed attempts can still be billed, so a running cost total for an eval loop on a Claude-powered app adds their usage from `errors.jsonl` to the spend in the `results.jsonl` files. Where cost is a guardrail, that sum is rebuilt each round. Two errors are possible near the limit: overspending without prior approval, and stopping cold while held-out test scores are plainly rising without offering more rounds. Both are avoided by treating the budget ceiling as a decision point.